**Selecting usage from federated identities**

Federated identities lack a tagged ID, which leaves nothing to pass to the `actor_ids[]` filter. Their token usage is selected by kind of identity, with the value `federated_actor`. The other three kinds are `api_actor`, `service_account_actor` and `user_actor`. All four are values of `actor_types[]` on the Claude API's Get Token Usage By Dimension endpoint, which is in beta.

```
GET /v1/organizations/analytics/usage?starting_at=2026-03-01T00:00:00Z&actor_types[]=federated_actor
```